If anyone could open a new Model Context Protocol (MCP) group without review, overlapping groups would soon split discussion and collaboration into too many places. To prevent this, the accepted design routes new Working Groups through a central check: a community moderator reviews the creation template and calls a vote among moderators, and core and lead maintainers can veto. The unreviewed approach, called a free-for-all WG/IG creation process (WG for Working Group, IG for Interest Group), was turned down in SEP-1302 (created 2025-08-05, status Final).